A machinist scripting a two-step job realizes the finishing pass was created before roughing, the cutter is on the wrong side of an edge chain, and a stock boundary she set earlier will not go away.

The Claude for Manufacturing plugin's CAD adapter reference covers all three as observed limits of the Fusion connector. CAM operations cannot be reordered through the API, so they must be created in order; on the `quote-build` CAM path that order is `op_seq`. Chain side is controlled only through `isReverted`. A stock-contour slot cannot be cleared once set, and the setup's virtual stock cannot be selected as a boundary. The reference gives two workarounds for the boundary: sketch a circle for it, or turn stock contours off:

```
useStockContours = false
```